**Decision guide: where each piece of a Claude Cowork plugin belongs**

Authors of a plugin for Claude Cowork must decide where to place each piece of content. These answers come from the best practices of the create-cowork-plugin skill, which Anthropic publishes in the cowork-plugin-management plugin of its knowledge-work-plugins GitHub repository. A skill here is a subdirectory of the plugin that contains a `SKILL.md` file.

**Is it core knowledge for a skill?** Put it in `SKILL.md`. Check the audience first: the skill's body holds instructions for Claude to follow and is not user-facing documentation. The plugin is documented separately in its `README.md`.

**Is it detailed reference material?** It belongs in the skill's `references/` directory.

**Is it a working example?** Use `examples/`. This three-way split among `SKILL.md`, `references/` and `examples/` is what the skill calls progressive disclosure.

**Is it a credential?** Supply it through an environment variable. Environment variables that an MCP config requires are documented in the README.

**Does it involve a remote server or tool permissions?** Use HTTPS for the server, and grant tool access on a least-privilege basis.

**Is the exact format of a component unclear?** The create-cowork-plugin skill keeps that detail in its own `references/` directory. Consult `references/component-schemas.md`, which specifies the format of every component type, covering skills, agents, hooks, MCP, legacy commands and CONNECTORS.md.

**Is a model of a whole plugin needed?** Open `references/example-plugins.md`. It contains three complete example plugin structures, at different levels of complexity.